A rheumatologist advising a small drug company wants to see whether its new gout treatment would be tried first, second or only after other options fail. A list of rivals sorted by company would not show that.

For this kind of disease, the synthesis phase (Phase 3) of asset-comps, a workflow in the anthropics/life-sciences GitHub repository, organizes the competitive map by line of therapy. The order is 1L → 2L → 3L → Pipeline, meaning first-line, second-line and third-line treatments followed by drugs still in development. The framework is meant for chronic diseases where treatment escalates, and gout and RA are the named examples. The reason is that this order shows the treatment ladder and where the subject asset, the drug the map is about, fits on it. The rheumatologist can read down the headings and find the rung the new drug would occupy.